**Case study: a security team maps its Claude data sources**

A security team at a Claude Enterprise customer listed what it already collected about Claude. It had two sources. An owner occasionally downloaded a CSV of organization events through the audit log export, found in claude.ai under Organization settings on the Data and privacy page (https://claude.ai/admin-settings/data-privacy-controls). The platform group also ran a collector that received Cowork's OpenTelemetry logging and Claude Code monitoring.

The team's first assumption was that the CSV came from the Compliance API, Anthropic's programmatic interface for activity records and content. It does not: the export is its own feature, offered to owners and primary owners. Since the team wanted a steady feed into its SIEM (security information and event management system), it chose to standardize on the Compliance API.

That choice opened three design decisions, and each was assigned to a person:

1. Which pattern to use for consuming the Activity Feed, the API's list of activity events.
2. How to correlate those events inside the SIEM.
3. What retention approach to take.

A fourth work item followed when an engineer pointed out that changes on the Security posture page can reach a SIEM and other security tools through the same API.

The last debate concerned session content. An analyst proposed reading Cowork and Claude Code conversations from the collector, which is possible because OpenTelemetry logging can capture prompts and responses. The team went the other way and followed Anthropic's recommendation, which is to retrieve the content of those sessions through the Compliance API. The collector kept its existing job of receiving telemetry.